The terminal window was closed by accident, and with it went the only printout from submitting 12,000 museum-shop postcard captions to Claude. The developer wants to check on the job but no longer knows what to call it.

Each batch in the Message Batches API has an `id`, a string like `msgbatch_01HkcTjaV5uDC8jWR4ZsDV8d`, and polling for status requires it. The value is available from two places. The response to creating the batch includes it, which is the natural moment to save it. If that response is gone, listing batches brings it back, because the list endpoint covers all Message Batches in the Workspace. With the Python SDK:

```python
import anthropic

client = anthropic.Anthropic()
for message_batch in client.messages.batches.list(limit=20):
    print(message_batch.id, message_batch.created_at)
```

The `created_at` timestamp helps the developer pick out the caption job, and its `id` then goes to `client.messages.batches.retrieve`.